`allowManagedHooksOnly` limits which Claude Code hooks run. A hook is a script that can allow, ask about or block an action. With the key set to `true` in administrator-deployed managed settings, the hooks that run are those defined in managed settings, Agent SDK hooks, and hooks from plugins that the managed settings force-enable. Hooks in user, project and local settings are skipped, including team hooks in a repo's `.claude/settings.json`. An approval gate stays enforced when it is defined in the managed `hooks` block.

```json
{
  "allowManagedHooksOnly": true
}
```